For one day, anyone with read access to a repository may be able to download its Claude Security scan report. This happens under two conditions: suggested fixes have been deferred to a second job, and some finding needs a new fix. The report then travels to the second job as an artifact with that one-day lifetime. The input value of the Claude Security GitHub Action that selects this arrangement is `suggest_patches: later`.